**Q: What's the smallest Python thing I can put behind a Claude Platform MCP tunnel to check that it works?**

A one-tool MCP server is enough for testing MCP tunnels, which are in research preview. Save this as `mcp-tunnel/hello_server.py`:

```python
from mcp.server import MCPServer

mcp = MCPServer("hello-server")


@mcp.tool()
def hello(name: str = "world") -> str:
    """Say hello to someone."""
    return f"Hello, {name}!"


if __name__ == "__main__":
    mcp.run(transport="streamable-http", host="0.0.0.0", port=9000, stateless_http=True)
```

It serves streamable HTTP on port 9000. Append it to the services in `docker-compose.yaml` as `hello-mcp`, which installs the `mcp` package at startup and then launches the script:

```yaml
  hello-mcp:
    image: python:3.13-slim
    working_dir: /app
    volumes:
      - ./hello_server.py:/app/hello_server.py:ro
    command: sh -c "pip install --quiet mcp && python hello_server.py"
    restart: unless-stopped
```